**I assumed the tool runner was Opus and Sonnet only. Can it drive Haiku, or the Fable and Mythos models?**

That assumption is too narrow. Alongside Opus and Sonnet models, the beta tool runner in Anthropic's SDKs (the helper that handles the tool-calling loop automatically) supports nine models from three other families.

For Haiku, the supported IDs are `claude-haiku-5-5` and `claude-haiku-4-5-20251001`. Fable has three: `claude-fable-5-2`, `claude-fable-5-1` and `claude-fable-5`. Mythos has four: `claude-mythos-5-2`, `claude-mythos-5-1`, `claude-mythos-5` and `claude-mythos-preview`.

Pass the ID as `model` when starting the runner. This Python example uses a `calculate_sum` tool defined with `@beta_tool`:

```python
runner = client.beta.messages.tool_runner(
    model="claude-haiku-5-5",
    max_tokens=1024,
    tools=[calculate_sum],
    messages=[{"role": "user", "content": "What's 15 + 27?"}],
)
```